**Q: `claude plugin marketplace update` works on some of my Claude Code marketplaces, but one of them just errors out and tells me to talk to an admin. What message is that?**

That is the error Claude Code gives for a seed-managed plugin marketplace. A marketplace is a catalog that Claude Code installs plugins from, and a seed-managed one was pre-populated by an operator through `CLAUDE_CODE_PLUGIN_SEED_DIR`. When you name such a marketplace in an update:

```shell
claude plugin marketplace update <name>
```

the command fails and prints this line, followed by a hint to ask your admin:

```text
Marketplace '<name>' is seed-managed (<dir>)
```

In the real output, your marketplace's name appears in place of `<name>`, and a directory appears in the parentheses in place of `<dir>`.